The author of an MCP server for bulk map-tile generation needs to know when to expect a cancellation. Users of her hiking app often interrupt the agent mid-job, and her server occasionally stops to ask which region to prioritize.

Her jobs run as MCP Tasks, long MCP calls in Claude Managed Agents sessions with async tools (beta, header `managed-agents-2026-04-01`). Anthropic's server sends a cancel request in both situations: when it ends the script, such as at an interrupt, and when the MCP Task asks for input, which a session can't give.

Either way, the call closes with an error result, and the work might still complete on the MCP server, so the cancel request doesn't guarantee a stop. She should handle cancellation in her server and take the region up front instead of asking mid-task.